Amara maintains a research lab's Python scripts, several of which open a connection to a tool server. Each script ends with its own hand-written teardown, and she keeps catching new ones in code review where a student forgot that step entirely.

The connection in question is the Client Session from the Model Context Protocol (MCP) Python SDK, and it requires proper resource cleanup once the code is done with it. The approach taught in the Claude Academy course "Building with the Claude API" is to wrap the session in a custom MCP Client class that handles the cleanup automatically. Students then use the wrapper instead of the raw session:

```python
async with MCPClient(
    command="uv", args=["run", "mcp_server.py"]
) as client:
    result = await client.list_tools()
    print(result)
```

`MCPClient` is the developer's own class, so Amara writes the cleanup logic there once and removes it from the individual scripts.